**We're rebranding. My plan is to remove the old logo from our live Linked billing app, see how the settings look, and back out at the prompt if I don't like it. Safe? Our org is on invoiced billing.**

There's no prompt to back out of. For an organization that Anthropic invoices for API usage and that buys no prepaid credits, removing a logo from a live app saves that change on the spot. Uploading the replacement saves immediately too. Other edits behave the same way once you click **Save changes**: the Claude Console asks for no confirmation, and no domain check or review follows.

Settle on the final logo before you touch the current one. Linked billing is part of the Claude Platform OAuth beta, where behavior can change.